Halfway through a support chat on Claude Opus 5.6, an app may want replies in a different tone. Rewriting the `system` prompt would alter content ahead of existing thinking blocks, which by default triggers a 400 error from the prefix check. On a supported platform, the fix is to append a `role: "system"` message, an approach that also preserves prompt cache hits. Timing matters for code still on Claude Sonnet 5 or Claude Opus 4.1, 4.5, 4.6, or 4.7: those models don't support such messages, so the change ships together with the migration.